**Comparison: chart work and dashboard work in Sisense MCP**

Sisense MCP, the connector between Claude and an organization's Sisense analytics, supports visual work at two levels: the single chart and the dashboard.

**The chart level** starts from a business question asked in plain language. Sisense constructs the query, executes it and hands back the numbers, which the user can then chart. Refinement is cumulative, since each turn in the conversation builds on the previous one. A user might add a filter, change to another chart type or break a metric down along different lines. The widget and chart tools are `createWidget`, `updateWidgetTitle`, `updateChartType`, `rebindWidgetQuery`, `updateWidgetSorting`, `updateChartTrendForecast`, `updateWidgetStyle`, `updateWidgetDataOptions` and `updateChartMeasureTypes`.

**The dashboard level** has two starting points. A user either opens a dashboard that already exists or builds one out of charts from the chat. From there the user can filter the dashboard or add an AI summary. The dashboard tools are `loadDashboard`, `createDashboard`, `addDashboardWidgets`, `removeDashboardWidgets`, `replaceDashboardWidgets`, `addDashboardFilters`, `addDashboardNarration`, `updateDashboardTitle` and `updateDashboardRowHeight`.

| | Chart level | Dashboard level |
|---|---|---|
| Starting point | The result of a plain-language question | An existing dashboard, or charts in the chat |
| Follow-up actions | Filter, switch chart type, break a metric down | Filter, add an AI summary |
| Number of tools | Nine | Nine |

Dashboards in Sisense MCP remain drafts in the chat and are never saved to Sisense.